The IAM policy named `AnthropicFullAccess` covers two requirements for whoever sets up Enterprise Frontier Safeguards (EFS), a beta feature, on Claude Platform on AWS. It carries the permission to set up storage, and it includes the AWS STS actions `sts:GetWebIdentityToken` and `sts:TagGetWebIdentityToken`. A principal that signs in under a custom policy gets neither automatically. That policy has to grant the storage permission and both STS actions explicitly.